# Decision guide: does your Agent Skill need plan-validate-execute?

Plan-validate-execute is an authoring pattern for Agent Skills, the packaged instructions and scripts that Claude runs in a code execution environment. Claude first writes its plan in a structured format, and a script then validates the plan before anything is executed. Laid out in full, the sequence is analyze → create plan file → validate plan → execute → verify. The pattern exists because Claude can make mistakes on complex, open-ended tasks, and a check on the plan surfaces them early.

**Adopt it if the Skill's work fits any of these descriptions:**

| Situation | Question to ask |
|---|---|
| Batch operations | Does one run change many items? |
| Destructive changes | Does the run overwrite or remove something? |
| Complex validation rules | Must the result satisfy many interacting conditions? |
| High-stakes operations | Would a mistake be costly? |

**What the extra stages give you:**

- Problems are found before changes are applied.
- A script provides objective, machine-verifiable checking.
- Planning is reversible, since Claude can revise the plan repeatedly while the originals stay untouched.
- Debugging is clearer, because error messages point to specific problems.

A typical batch case is filling 50 PDF form fields from a spreadsheet. There the plan is a `changes.json` file that passes validation before it is applied. Skipping that check leaves room for non-existent field references, conflicting values, missed required fields and wrongly applied updates, all of which would land directly in the document.